`not_captured` is never the way the Compliance API reports local session messages that are blocked by an unusable customer-managed encryption key. In Claude Enterprise organizations with such keys, transcripts of local sessions (those on users' machines) are encrypted under the key and returned as usual. While the key cannot be used, for example because it was disabled, revoked, or cannot be reached, the messages endpoint answers 503 Service Unavailable for the affected pages. Session listing and metadata retrieval keep working.